`shared/evals/report/SCHEMA.md` is the field reference that lets a Claude API skill eval runner be written in any project language. This matters in Python-only projects, where neither `node` nor `bun` may be installed and the user is not asked to install one. The replacement runner writes into variant directories named `baseline` or `v<N>`, producing `results.jsonl` rows, `traces/<id>_rep<k>.json` transcript files and `errors.jsonl`.